**Keeping track of comment deadlines on proposed rules**

Proposed rules (NPRMs) carry comment periods, and regulatory counsel must know which ones are open, when each closes and what was decided about filing. The regulatory-legal plugin in Anthropic's claude-for-legal repository gathers the open periods, the comment deadlines and a log of file-or-not decisions in one skill, which users run with:

```
/regulatory-legal:comments
```